For Claude to follow a conversation sent through the Anthropic Python SDK, each turn states who is speaking and what was said. A Python dictionary carries both pieces, and one such dictionary goes into the `messages` list of `client.messages.create()` for every turn. The speaker is marked as `"user"` or `"assistant"` under the key `role`, and the text itself goes under the key `content`.

```python
messages=[
    {
        "role": "user",
        "content": "What is quantum computing? Answer in one sentence"
    }
]
```